**Q: An MCP server returned `"ttlMs": 60000` and `"cacheScope": "private"` when I read a resource. Is that 60000 seconds, and can I reuse the cached copy for everyone?**

No on both counts. These are the two caching hints in a Model Context Protocol (MCP) `resources/read` result in version 2026-07-28:

```json
"ttlMs": 60000,
"cacheScope": "private"
```

`ttlMs` is measured in milliseconds and says how long your client may consider the result fresh. A value of `60000` therefore means 60 seconds.

A `cacheScope` of `"private"` means that caches must not share the result across authorization contexts. If you fetched calendar data under one authorization context, your cache must not serve that copy to a request made under a different one, even while the result is still fresh.